**`srt-win profile status` shows a folder as `notGranted`. Meaning?**

In the Windows (alpha) profile read grant of Anthropic Sandbox Runtime (srt), `notGranted` marks an object that was supposed to become readable but whose access list cannot be written. Because the grant could not change that list, the object remains unreadable to sandboxed commands. If the object is a directory whose children are granted one by one, nothing beneath it gets granted either. An item like this does not make the grant fail, and it does not leave the grant incomplete.